At 2:10 p.m., a developer for an airport parking service reran setup on the host that connects Claude to the reservation tools. She wants proof that the running proxy picked up the new certificate, and the only reload message she can see is stamped 1:40.

That message doesn't count. When a Claude Enterprise MCP tunnel on Docker Compose switches to a certificate authority (CA) that setup added, a `TLS certificate reloaded` entry counts only if its time is after setup ran. Once the `openssl verify` check has printed `OK`, she reruns this command from the deployment directory on the first host:

```bash
docker compose logs --since 1h mcp-proxy
```

She repeats it until a later entry shows. If none appears after 2 minutes, she creates the proxy and tunnel client containers again instead. Research preview tunnels need release 3.0.0 or later for these steps.